A developer whose project touches several Zoom products needs one place that lines up the common `.env` keys across them. The Zoom plugin for Claude, in the partner-built folder of anthropics/knowledge-work-plugins, splits this job in two. Detailed, product-specific guidance stays in a `references/environment-variables.md` file inside each product skill, such as `oauth`, `meeting-sdk`, `webhooks` or `probe-sdk`. The shared normalization map that links to those files belongs to the general skill and is titled "Cross-Product Environment Variables (Hub)".